**Q: For capacity planning I count one request against whichever model ended up answering. Correct?**

That undercounts. With server-side fallback on the Claude API (beta, `server-side-fallback-2026-07-01`), a refused request is retried on another model, and every attempt that runs counts against its own model's rate limits, including one that declined. If `claude-fable-5` refuses and `claude-opus-4-8` answers, each model's limits are used by its own attempt.

Your rule does hold for a turn served by sticky routing, where a later request in the conversation goes straight to the fallback model: it counts only against that model's limits. An attempt that a rate limit blocks uses no tokens but still counts as one request.